**Testing both ways a Probe SDK diagnostic can end**

Validating only a diagnostic that runs to completion covers half of one upgrade step for the Zoom Probe SDK, because the early stop path has to be validated as well. A separate step asks for every renderer target to be validated across your browser matrix. Both requirements come from the Safe Upgrade Checklist in the Probe SDK versioning and compatibility reference of the Zoom plugin, a partner-built Claude plugin in anthropics/knowledge-work-plugins.